Yusuf's company runs several internal services behind one login system. His Python connector stores scanned delivery notes that drivers pass along from Claude. He wants it to reject a credential that was meant for a different service, and his tool code needs access to the accepted one.

In Anthropic's Python sample for file uploads, run on `mcp` 2.3.0 with the experimental MCP extension `io.modelcontextprotocol/files`, that job belongs to `TOKEN_VERIFIER`. Yusuf defines it as an object with an async `verify_token` method. The method returns `None` when a token is invalid, expired, or issued for another server. For a valid token it returns an `AccessToken`, which his code reads like this:

```python
from mcp.server.auth.middleware.auth_context import get_access_token

token = get_access_token()
```

`TOKEN_VERIFIER` has to stay in place together with `AUTH`, the SDK's `AuthSettings`. If they are removed, a call with no token reaches the tool.